# How to run the Claude Code self-hosted runner orchestrator under systemd

Self-hosted environments, in public beta on Team and Enterprise plans, run Claude Code cloud sessions on your own infrastructure. With on-demand runners, an orchestrator process calls your `spawn-runner` hook to start runners. These steps let systemd stop or restart the orchestrator without cutting off running hooks.

**1. Give hooks time to finish.** The `--shutdown-drain-sec` flag, which requires Claude Code v2.1.299 or later, sets how long running hooks get after `SIGTERM`. At default settings, use 70:

```bash
claude self-hosted-runner orchestrator \
  --environment-secret-file /etc/claude/environment-secret \
  --hooks-dir /etc/claude/hooks \
  --shutdown-drain-sec 70
```

**2. Match the stop timeout.** Pair that value with `TimeoutStopSec=85`. If you changed `--hook-timeout`, recompute both numbers. The drain needs at least `--hook-timeout` plus 10 seconds, which lets a hook launched just before `SIGTERM` complete. The stop timeout needs at least the drain plus 15 seconds, a figure that appears at startup on the log line containing `shutdown drain:`.

**3. Send one signal to one process.** The orchestrator should receive exactly one `SIGTERM`, since a second ends the drain wait early. systemd's default, `KillMode=control-group`, also signals the hooks, and a hook can then die before submitting its workload.

**4. Check your hook before changing `KillMode`.** If the hook submits its workload to a platform and exits, make the orchestrator the unit's main process and set:

```ini
KillMode=mixed
TimeoutStopSec=85
```

`KillMode=mixed` directs `SIGTERM` at the main process only. The setting harms a hook that starts runners as processes inside the orchestrator's own unit. Those runners get no `SIGTERM`, systemd later sends them `SIGKILL`, and they exit without draining their sessions or running their `post-session` hook.